# Troubleshooting: a Kotlin MCP client that will not build or connect

These checks apply to the sample command-line chatbot that is built on the Model Context Protocol (MCP) Kotlin SDK, launches a local MCP server from a file path, and sends queries to Claude.

**The project does not build.** Start with the toolchain. JDK 17 is the minimum, and `gradle` must be installed alongside `java`. Run `java --version` to see what the machine has.

**The program throws `IllegalArgumentException`.** The message "Server script must be a .js, .py or .jar file" comes from `connectToServer(serverScriptPath: String)`, which looks at the text after the last dot in the path to decide how to start the server. Only three extensions are recognized:

| Extension | Launch command |
|---|---|
| `.js` | `node` |
| `.py` | `python` on Windows, `python3` on other systems |
| `.jar` | `java -jar` |

Point the client at a file of one of those types.

**The server starts but the client cannot connect.** Compare protocol versions. The client speaks MCP 2025-11-25, which is what the latest stable release of the Kotlin SDK supports. Any server that accepts that version is reachable. A server that accepts nothing but 2026-07-28 is not.

**No API key is available.** An Anthropic API key is a requirement, and the Claude Console issues it. Set it in your shell:

```bash
export ANTHROPIC_API_KEY='your-anthropic-api-key-here'
```

Make sure the placeholder text was swapped for the actual key, and treat the value of `ANTHROPIC_API_KEY` as a secret while you debug.